**Handover memo: the weekly posture export**

Priya, you are taking over the shell job that exports Security posture results from the Claude Compliance API. It uses a Compliance Access Key for the parent organization, which can name any linked organization, and it makes one call per organization:

```bash
curl --fail-with-body -sS \
  "https://api.anthropic.com/v1/compliance/organizations/$ORG_ID/security_posture" \
  -H "x-api-key: $ANTHROPIC_COMPLIANCE_ACCESS_KEY" \
  -H "anthropic-version: 2026-10-21" \
  -o "posture-$ORG_ID-$(date +%F).json"
```

`ORG_ID` is the linked organization's `uuid`.

Please keep the saved files. The endpoint stores nothing from a call, and calling it again evaluates each control anew. A rerun gives you the results as of the rerun and cannot reproduce a deleted file.

People sometimes ask about the `compliance_api_accessed` activities that the job produces. A request records one whenever it clears the key, scope, and version checks without a query parameter, and failed requests count as well as successful ones. Moving to keys for a single organization on Claude Enterprise would not remove these records, since that kind of key produces them too.

You will also be asked why `organization_uuid` is `null` on our activities. That is the expected value for a key for the parent organization. To tell someone which organization a given request read, open the activity's `url`, which names it. For our job, matching the `ORG_ID` from a file name against the `url` shows which activities concern that organization.